Counting tokens does not let an embedded image slip past a check that message creation would apply on the Claude API. When the Messages API would turn an image block away because of how that block is configured for oversized images, the token counting endpoint (`messages/count_tokens`) turns it away in exactly the same manner. The block-level setting behind this matching behavior is `"oversized_image": "error"`.